An IT administrator at a university tests a Zoom integration under her own login and it runs cleanly. When a department assistant tries it, it fails. She needs a short list of differences to check.

The Zoom plugin's Token and Scope Troubleshooting guide, in Anthropic's knowledge-work-plugins repository, says a "works on my account" failure usually means one of four things:

- The other account has a different plan or different features enabled.
- The user is missing an admin role or privilege.
- The endpoint requires an `:admin` scope, but the token only has a user scope.
- The code uses the wrong `me` semantics for the app type, where `me` appears in paths such as `GET /v2/users/me/token?type=zak`.

She compares the assistant's setup with her own on each of the four points in turn.